Effort, the Claude API setting for how many tokens Claude spends on a response, is calibrated separately for each Claude model. A level picked while testing one model is therefore not a settled choice for another. The check is an effort sweep, which sends the same prompt at every level and compares tokens and time. Anthropic recommends running one at two moments: when a developer adopts a model, and when a developer tunes a route in an app.